Analysts using Aisha's reporting tool keep cancelling jobs because a helper agent seems frozen. Often the helper has only hit an API rate limit and is waiting to try again, but her progress panel shows nothing that explains the pause.

The Claude Agent SDK for TypeScript can tell her interface what is happening. Version 0.3.214 added two optional fields, `subagent_type` and `subagent_retry`, to `tool_progress` messages, so that clients can show a subagent waiting out an API rate-limit retry. A subagent is an agent started by the main agent to handle part of the work. Aisha can watch the `tool_progress` messages for these fields and use them to display a notice that the subagent is waiting to retry. Since both fields are optional, her panel must still render progress messages that lack them.